**`block.type == "tool_use"`: selecting Claude's call by type**

The test `block.type == "tool_use"` picks Claude's tool call out of a Messages API response in the Python SDK. It is needed because the `tool_use` block has no guaranteed position: a response might place text blocks ahead of it in the `content` array. Once the block is selected, its `name`, `input` and `id` attributes give the tool to run, the arguments, and the identifier for the result.

```python
tool_use = next(block for block in response.content if block.type == "tool_use")
print(tool_use.name)
print(tool_use.input)
print(tool_use.id)
```